Three factors explain one company's choice of Claude in Amazon Bedrock, as Anthropic's case study tells it: Anthropic's focus on safety, Claude's consistency in meeting rigorous standards, and the enterprise advantages that Amazon Bedrock offered. The selection of Claude followed extensive evaluation against automated and human expert benchmarks. The company was Thomson Reuters, which uses Claude as part of its strategy to power its AI platform CoCounsel.